Two behaviors can surprise code moved to Claude Opus 5.6 or Claude Sonnet 5.6 on the Claude API. First, a request that uses structured outputs or strict tools may halt, and the value reported is `schema_enforcement_failed`. Second, an interface that shows thinking summaries receives no summary text while a thinking block is still in progress; the text comes when that block finishes. That timing applies to the thinking option `display: "summarized"` on both models.